**Decision Guide: Choosing a Cell State in /claim-chart**

The `/claim-chart` skill, from the litigation-legal plugin in Anthropic's claude-for-legal repository, assigns each charted element a state and colors the spreadsheet cell to match. These questions follow the instructions it gives Claude.

**Can a pin cite be produced?** A pin cite is an exact locator, such as a column/line, page, deposition page:line, Bates number or ¶. If Claude cannot produce one, it must not invent one, and the cell is marked `needs-evidence` or `gap`. In a patent chart `needs-evidence` is orange, while in a civil chart `gap` is red.

**Is the evidence thin?** The same two labels apply, and extrapolation is ruled out. Under the "no silent supplement" rule, Claude may not fill the hole from web search, from training data, or from "how these cases usually go."

**Is it uncertain whether the element is met?** Claude flags the issue and leaves the decision to the attorney. The `partial` state, yellow in both modes, identifies what part is missing.

**Which other colors can appear?** In patent mode, white means `mapped`, yellow also covers `construction-dependent` and DOE (doctrine of equivalents), and red means `not-found`. In civil mode, white means `supported`, yellow also covers `disputed`, and orange means `needs-discovery`.

**Does a white cell end the inquiry?** It does not. The skill regards every pin cite as a claim about the cited document that the attorney verifies. Each verbatim quote must have its origin recorded in the companion CSV and the hidden source column, since the skill does not count an unsourced quote as evidence.